**What does `Environments.Archive` actually do in Managed Agents? I have sessions still using the environment and don't want to call it blind.**

Archiving turns the environment read-only, and the sessions that already exist continue. Your current sessions are therefore not stopped by the call. In the Anthropic Go SDK the method is in the beta namespace and takes the environment ID followed by an empty params struct:

```go
_, err = client.Beta.Environments.Archive(ctx, environment.ID, anthropic.BetaEnvironmentArchiveParams{})
if err != nil {
    panic(err)
}
```

Deletion is a separate operation with a stricter rule: `client.Beta.Environments.Delete` works only if no sessions reference the environment. With sessions still pointing at yours, `Archive` is the call that fits your situation.